A genealogist runs a script several times a day to transcribe and cross-reference old parish records. Its first line defines the assistant from scratch, because that kept everything in one file. The script works, so she asks a developer friend whether the shortcut does any harm.

With Claude Managed Agents, calling `agents.create()` at the top of every script run is an anti-pattern with three costs. First, each run leaves another agent object behind, and these orphans accumulate. Second, every invocation pays the latency of the create call. Third, it defeats versioning: an agent is a persisted, versioned configuration meant to be updated in place, and a fresh object per run bypasses that model.

The fix is to call `agents.create()` once, store the returned agent ID in config, an environment variable or a database, and have the script call only `sessions.create()` with that ID.